**Script can't delete a memory from inside the sandbox. Wrong key, or something else?**

My cleanup code runs in a `limited` cloud sandbox on Claude Managed Agents (beta) and calls the Claude API to remove old memories. It gets a 403.

**Answer:** The start of the message tells you which case you hit. For memory store, memory and memory version requests there are two:

- `This credential's organization is not allowed from this sandbox or network.` The request failed because another organization owns the key.
- `Requests sent from a sandbox with restricted network access are not allowed to create, change or delete memory stores or memories.` This covers the other requests that make a change.

Both are 403 errors from the Claude API, so `allowed_hosts` won't fix them. Move the cleanup calls out of the sandbox.